**`"*": "ask"` in a managed MCP server's `toolPolicy`**

Setting `"*"` to `"ask"` in the `toolPolicy` of a `managedMcpServers` entry makes Claude request approval before it lists or reads that server's resources, including in tasks that use the **Skip all approvals** mode. Resources, such as documents, are available to Claude in Claude Desktop on 3P 20.24353.0 or later, and without this value Claude reaches them in those tasks unprompted. The setting has a second effect: every call to a tool that lacks its own entry also triggers a prompt.

```json
"toolPolicy": {
  "*": "ask"
}
```